Suppose an agent on the Claude API issues many small tool calls, opens with long lead-in text and confirms its work at length. To get a smaller number of more-consolidated tool calls, reduced preamble and shorter confirmations, lower the effort level. Effort is the parameter set through `output_config: {effort: ...}`, and lower values favor token efficiency over thoroughness.